# The Figma Connector for Claude: An Overview

The Figma connector in the Claude marketplace is the Figma MCP server. Its listing sums up the purpose in one line, "Generate diagrams and better code from Figma context," and says that the server helps a user pull in Figma context and generate high-quality code that aligns with the user's codebase and design intent. The listing page carries an Add to Claude link.

Two kinds of Figma file can supply material. The server retrieves code resources from Figma Design files and from Figma Make files, and the listing presents this retrieval as a way to turn ideas into production apps.

A user has two ways to point an AI agent at the design that should become code. The first is to select a frame in Figma. The second is to provide a node URL. With either one, the agent turns the indicated design into code.

Design context, in the listing's usage, is the information held in a design's layers. The Figma MCP server can extract three kinds of it: variables, components and layouts. The stated reason for pulling these out is to ensure that builds adhere to design patterns.

These capabilities address different questions in a design-to-code task. File retrieval determines where code resources come from, the frame selection or node URL determines which design the agent works on, and layer extraction supplies the variables, components and layouts that a build is meant to follow.